Before a small video agency adopts a YouTube research tool for Claude, its operations lead, Dele, wants an inventory of exactly what comes in the package.

The vidIQ plugin's page in the Claude plugin marketplace lists seven items under "What's included":

- `vidiq-channel-audit`, for auditing an authorized channel
- `vidiq-comment-insights`, for audience research in YouTube comments
- `vidiq-competitor-watchlist`, for auditing a channel's competitor watchlist
- `vidiq-get-started`, for setup and troubleshooting
- `vidiq-new-upload-review`, for assessing a fresh upload
- `vidiq-next-video-planner`, for ranking next-video opportunities
- `vidiq-mcp-specialist`, for research, routing requests, media jobs and authorized account changes

Dele can match these seven names against the agency's tasks. Three of them, the channel audit, the competitor watchlist and the next-video planner, are described as working on an authorized YouTube channel.